**The pipeline in "Knowledge graph construction with Claude"**

The Claude Cookbook guide "Knowledge graph construction with Claude" runs in four steps. First, structured outputs, which constrain Claude's reply to a schema, extract typed entities and subject–predicate–object triples. Second, Claude-driven entity resolution collapses surface-form variants, the different names for one thing, into canonical nodes, taking the place of brittle string-similarity heuristics. Third, the results are assembled into an in-memory graph. Fourth, multi-hop questions are answered by serializing subgraphs and sending them back to Claude.